No client, account or personally identifiable information (PII) is accessed, returned or stored by the connector that brings Vanguard's model portfolio data into Claude, according to its marketplace listing. What it exposes is limited to US model data that is publicly available, and its access is read-only. These limits make up the stated data scope of Vanguard Advisor Tools.